supersql-agents is one of the skills in the Supersql plugin for Claude. It covers agents working on a person's own Postgres and SQLite databases by way of the Supersql app on a Mac. According to the plugin's listing, Claude Code, Claude Desktop and Cursor connect through the app's local MCP server, and their access is read only.